# Platform notes for Claude Desktop: macOS, Linux and Windows SSH hosts

Three changes from late September and early October 2026 depended on the operating system.

## macOS

Computer use requires macOS 14 or later. Version 2.19675.0 (2026-10-01) removed it from macOS 13 and earlier, where its screenshots could never be taken. The release also kept the Computer use section visible in Settings, with an explanation of why the feature is unavailable when it is.

## Linux

The Linux app downloads a spellcheck dictionary. For third-party (3P) deployments, v2.19675.0 put that download on the Egress Requirements list of outbound connections. It also widened `disableNonessentialServices`: on Linux, the setting skips the download and turns spellcheck off. When a Linux user in a 3P deployment reports that spellcheck is gone, check whether that setting is in force.

## Windows SSH hosts

A worktree session is a Code tab session that runs in a separate Git checkout. Version 2.16120.0 (2026-09-29) changed these sessions to take project settings, hooks and MCP servers from the project folder that the user opened, instead of from the worktree's checked-out branch. Windows SSH hosts were included as of that release. Two conditions matter:

- The session must run on Claude Code 2.1.275 or later.
- Where the session runs outside the opened folder, that folder's `.claude` config and `.mcp.json` are read-only.